**Q: We limit M365 write actions to a few people. One of them hit a permission error that points at admin consent. I should just grant it, shouldn't I?**

Don't, because that undoes your limit. For the remote Microsoft 365 connector in Claude Desktop on 3P, both the admin consent link and the **Grant admin consent for {your organization}** button on the **M365 MCP Server for Claude** app's **Permissions** page approve the write scopes for every user, even when a permission error sends you there.

Fix the failed write action by adding the missing scope to that one user's grant. If you later use the link or the button to approve a permission that Anthropic adds, revoke the write scopes for the tenant again afterward.